**How to forward a third party's message to Claude**

Forwarding a third party's words as a standalone `user` message is the thing to avoid while working with slow tool calls whose results come later. The developer's code should also state the origin of the words when it passes them along. Both steps address the chance that the forwarded text is read as the outcome of a pending call. They are the guidance for relaying outside text in Claude Messages API applications that use async tools; risky steps still need checks in application code.